A stream that ends with an API error during an automated Claude tool loop can come from output that failed to match its schema, which is a rare event. This happens with some streams inside a message thread. The Claude SDK tool runner (beta) works in such a thread unless you run it without one, since it defaults to a thread anywhere message threads are available.